**Discovering biomedical data and project structure with Claude**

Finding biomedical data anywhere in Synapse and viewing how a project is structured are both possible from within Claude. Users who are authorized can also pull up information about their data assets. All of this runs through the Synapse.org connector, one of the direct links to outside platforms that Claude for Life Sciences provides.